Evidence of serving identity and wiring, called wiring receipts, decides whether a result from one arm (one tested configuration) of a Claude cost-reduction eval can be believed. The recorded model id must be read from the API response, not copied from the config. Usage fields must be confirmed present for each case, which requires an eval surface that reports them. Any auto-retry scoring that passes a case on either attempt must be disabled. A result that lacks these receipts is not evidence.